**1-hour system marker with a 5-minute automatic tail**

A 1-hour explicit marker on the system prefix, followed by a 5-minute automatic entry for the conversation tail, is a valid prompt caching setup on the Claude API. It satisfies the TTL ordering rule because the longer lifetime appears first. The opposite arrangement, a 5-minute marker before a 1-hour automatic entry, breaks the rule. The top-level field below uses its 5-minute default and requires a model and platform with automatic caching.

```json
"cache_control": {"type": "ephemeral"},
"system": [
  {"type": "text", "text": "<static prefix>", "cache_control": {"type": "ephemeral", "ttl": "1h"}}
]
```